**Bare mode (Claude Code)**

Bare mode is how Claude Code starts when you pass the `--bare` flag:

```
claude --bare
```

In bare mode, Claude Code starts without your hooks, skills, custom commands, subagents, MCP servers, auto memory (the notes Claude writes for itself), or `CLAUDE.md` (your persistent instructions for Claude). The exception is skills in a directory that you pass with `--add-dir`. Bare mode is recommended for CI and scripted calls.